**Is Claude's Mobile app restriction airtight against a determined user?**

No. The setting, available on Team and Enterprise plans, is a policy control for official Claude apps and mobile browsers. It isn't designed to stop a modified app, a custom client, or a browser that hides what it is.

If you need stronger controls, use it together with other measures: SSO (single sign-on), IP allowlisting, and device management. IP allowlisting is in public beta and is available on Enterprise plans.